Claude Tag can check in on its own inside Slack instead of waiting for another mention. Two examples are posting a message when a job finishes and tagging a person when a thread stalls. Claude Tag is the integration that lets people hand tasks to Claude by tagging @Claude, and it is offered in beta on the Team and Enterprise plans.